**Changing settings without restarting the conversation**

Users of Kwame's TypeScript Agent SDK chat tool can pick another model or permission level from a menu. Today he tears down the session and starts a new one each time.

The `Query` object that `query()` returns reconfigures a live session. Three methods work only in streaming input mode: `setPermissionMode(mode)`, `setModel(model?)` and `applyFlagSettings(settings)`. A session in `auto` permission mode changes to `default` if the new model doesn't support auto mode.

```typescript
// q is the Query object
await q.setModel("default"); // back to Claude Code's default model
```

`setMaxThinkingTokens(number | null)` exists too, but it is deprecated in favor of the `thinking` option. For a choice that should persist into later sessions, `updateSettings(source, settings)` writes one allowlisted key, with `source` set to `'localSettings'` or `'userSettings'`. That method requires TypeScript SDK v0.3.257 or later.